"Limiting the longest task" is the fifth latency lever in the Claude Cookbook notebook "Latency Optimization on the Claude API". It targets the slowest tasks that a Claude agent runs and puts a bound on them. The limits can be enforced in either of two places: by the developer's own code or by the Claude API. The notebook lists this lever separately from those that manage tokens, the agent loop, or model settings.